The join-keys reference of the Claude for Manufacturing `data-consolidate` skill sets two hard rules for normalization, and the first reads: "Compare on the normalized form; store and display the original." The consolidated dataset carries each originating system's own identifier verbatim alongside the normalized key, and a normalized value never overwrites it. The aim is that someone at the plant searching for `PN-4471-B` in their own vocabulary will find it.